The scripts for a museum audio guide are plain text files hundreds of lines long, and curators ask Claude to add a sentence "after the part about the bronze helmet." The developer returns raw, unnumbered text whenever Claude reads a script, which leaves Claude with no line positions to refer to.

With the text editor tool (`str_replace_based_edit_tool`) on the Claude API, the application can prefix each line with its number when answering a `view` call, joining the lines with `\n`. A code line then looks like `19:     for num in range(2, limit + 1)`.

```python
def numbered(text):
    return "\n".join(f"{i}: {line}" for i, line in enumerate(text.splitlines(), start=1))
```

This Python helper produces the `content` of the `tool_result` block. Numbering is not required. However, `view_range`, which reads a slice of a file, and `insert_line`, which places new text, both rely on it to land correctly.